A request that leaves effort unset drops a level when its model changes from Claude Opus 5, or an older Opus model, to Claude Opus 5.5. The older models fall back to `high`, whereas the newer one falls back to `medium`, its recommended starting level. All five levels are available on Claude Opus 5.5, and several should be tested on real tasks rather than inherited from a previous model. Requests at `xhigh` or `max` need a large `max_tokens` value.